**"success" isn't a valid status?**

*Tried `status: "success"` on a finished async tool call. 400. What's the right word?*

Use `"completed"`. For async tools in the Claude Messages API, the `status` field of a `tool_result` block takes exactly three values: `"running"`, `"completed"` or `"failed"`. Anything else, such as `"success"`, `"done"` or `"error"`, returns a 400 `invalid_request_error` with the message `Input should be 'running', 'completed' or 'failed'`.

```json
{
  "type": "tool_result",
  "tool_use_id": "<id of the tool_use block>",
  "status": "completed",
  "content": "All 12 files were uploaded."
}
```

If your backend has its own vocabulary for job states, translate it to one of these three before building the block.